A developer at a travel agency wants separate helpers for destination research, hotel shortlisting and quoting. She expects some special object type for helpers and isn't sure what to create.

In Claude Managed Agents (beta), a specialist subagent is a full agent with its own model, prompt and toolset. The Claude Cookbook multiagent recipe of May 3, 2026 creates each one in Python with `client.beta.agents.create` and keeps the returned `id`:

```python
import anthropic

client = anthropic.Anthropic()
MODEL = "claude-opus-5"
BETAS = ["managed-agents-2026-04-01"]

def make_agent(name, description, system, tools):
    a = client.beta.agents.create(
        name=name,
        description=description,
        model=MODEL,
        system=system,
        tools=tools,
        betas=BETAS,
    )
    return a.id
```

She calls `make_agent` three times, once per helper, with a different name, description, system prompt and tool list each time. She stores the three IDs that come back, just as the recipe stores one for each of its specialists.